`portfolio-review` is a skill included in the BlackRock Advisor Center plugin on the Claude marketplace. It reviews a saved portfolio, a household or a model using Advisor Center analytics, and presents the result in four sections that render inline in the chat. According to the listing, the content includes a portfolio snapshot, stress scenarios, opportunities and fund health.